An application that needs to know when a recurring agent job has been paused, unpaused or archived does not have to check its state over and over. In Claude Managed Agents, currently in beta, that job is a scheduled deployment: an agent that starts sessions on a cron schedule. The platform sends a webhook event on each such lifecycle change. To handle them, look to the webhook category called Deployment events.